**`gh` commands fail during `/code-review`. Fix?**

Anthropic's Code Review Plugin relies on `gh`, the GitHub CLI, and its README gives three fixes for failing commands. Install the GitHub CLI if it is missing; on macOS that is a Homebrew command, and the installation page at https://cli.github.com/ is the alternative. Next, authenticate the tool. The two commands are:

```bash
brew install gh   # macOS
gh auth login
```

Finally, verify that the repository you are working in has a GitHub remote. A Git repository with GitHub integration and an installed, authenticated `gh` are both listed among the plugin's requirements.